**My guess is that updating a federation issuer in the Claude API is a POST to the same URL I use to fetch it, not a separate PATCH route. Is that correct?**

Yes, that is how it works. A single federation issuer, one of the Claude API's workload identity federation resources, is addressed by its `federation_issuer_id`. A `GET` on that path retrieves the issuer, and a `POST` to the identical path updates it:

```
GET  /v1/organizations/federation_issuers/{federation_issuer_id}
POST /v1/organizations/federation_issuers/{federation_issuer_id}
```

Retrieval and update both require an OAuth access token with the `org:admin` scope, obtained from `ant auth login --scope org:admin` or a workload identity federation rule. Admin API keys are not accepted.